A graduate student has been pasting his research agent's answers into a spreadsheet and marking them by hand. He wants one table of score and token use per question.

The Claude Cookbook's agentic search harness (Python SDK, Messages API, `claude-sonnet-5-5`) builds that table in a loop. `sample()` is the notebook's function that runs the agent on one question. `grade_response`, imported from `utils.agentic_search`, has a fixed judge model, `GRADER_MODEL = "claude-opus-4-6"`, compare the answer with the gold answer and returns F1, which combines precision and recall.

```python
rows = []
for q in SAMPLE_QUESTIONS:
    r = sample(q["problem"])
    g = grade_response(client, GRADER_MODEL, q, r["text"])
    rows.append(
        {
            "id": q["example_id"],
            "tool_calls": r["tool_calls"],
            "in_tokens": r["usage"]["input_tokens"],
            "out_tokens": r["usage"]["output_tokens"],
            "f1": g["f1"],
            "answer": g["extracted_answer"][:60],
        }
    )
df = pd.DataFrame(rows)
print(f"\nMean F1: {df['f1'].mean():.2f}")
```

He should keep the grader model the same whichever model he tests, because grading with the model under test makes scores incomparable.